**My setup script got a 409 the second time it called `POST /v1/organizations/federation_issuers`. What happened, and what names are allowed anyway?**

The second call probably reused a name. In the Claude API, each federation issuer (an OIDC provider trusted for workload identity federation) has a `name` that must be unique within the organization, and creating another issuer with a duplicate name returns HTTP 409.

The name is a slug identifier that the admin chooses. It can contain lowercase letters, digits and hyphens, and it must be between 1 and 255 characters long. So `github-actions` fits the format, while `GitHub Actions` does not, because of its capitals and its space. If you do need a second issuer, give it a different slug.